Amara is a blind backend engineer, and her speech software stumbles over the boxes and moving indicators in Claude Code's terminal interface. A teammate tried to help by adding a variable to the project's settings file, but nothing changed.

What she needs is screen reader mode, which renders flat text without decorative borders or animations. The environment variable `CLAUDE_AX_SCREEN_READER` turns it on when set to `1`. Claude Code ignores this variable in project and local settings, which explains the failed attempt. Her shell is a place that works:

```bash
export CLAUDE_AX_SCREEN_READER=1
claude
```

Adding the `export` line to `~/.zshrc` or `~/.bashrc` covers every session. The value `0` does the opposite, forcing the mode off even when the `axScreenReader` setting is `true`. The `--ax-screen-reader` flag takes precedence over the variable. Claude Code v2.1.181 or later is required.